To see how their sleep has changed, an Android user can type "Show me my sleep trends" in the Claude app. If permission isn't yet in place, a prompt appears where the user picks the data types to share, and Claude follows with an analysis that often includes charts. This flow runs on Claude for Android's Health Connect integration, in beta for Pro, Max, and Ultra plans only, on Android 14 or later, in the US. The insights are not medical guidance: Claude isn't a medical device, and a licensed professional should always be consulted.